**Q: Prerequisites for the Benchling connector in Claude?**

You need to be a Benchling customer, and all three of these conditions must be met:

1. Benchling AI (Deep Research) is enabled in your tenant.
2. You have API access, specifically the V3 APIs, including the AI Agents endpoint.
3. Benchling remote MCP (Model Context Protocol) is enabled for your tenant.

With those in place, you connect Claude to the Benchling connector and authenticate with your Benchling login credentials. Benchling's MCP Server Documentation has further details on getting access.